**Policy Diff and Gap Tracker**

Policy Diff is an agent in the `regulatory-legal` plugin of Anthropic's Claude for Legal repository. It diffs, or compares, a specific regulatory change against the indexed policy library. Gap Tracker, in the same plugin, is the tracker of open gaps, meaning what has been flagged and not yet closed. Their commands, in that order, are:

```
/regulatory-legal:policy-diff
/regulatory-legal:gaps
```

Like every output of these plugins, the results are drafts for attorney review.